# A pairing session: rescuing an old script on `anthropic` 1.x (Python)

Mara had upgraded the `anthropic` Python SDK to 1.x, and her script no longer got past its first line. She showed Devin the code:

```python
from anthropic import AI_PROMPT, HUMAN_PROMPT

completion = client.completions.create(
    model="claude-2.1",
    max_tokens_to_sample=256,
    prompt=f"{HUMAN_PROMPT} What causes tides?{AI_PROMPT}",
)
print(completion.completion)
```

**Mara:** Did the constants move to another module?

**Devin:** They were removed. Version 1.x drops all of Text Completions: `HUMAN_PROMPT`, `AI_PROMPT`, the `Completion` types and `client.completions.create()`, which called `/v1/complete`. `AnthropicBedrock` lost it as well. You port to `client.messages.create()`, and it is the one change in this upgrade that is not mechanical.

**Mara:** What happens to the prompt string?

**Devin:** The text between the two markers becomes a `user` message. If you had instructions ahead of the first `HUMAN_PROMPT`, they would go in `system=`, and a back-and-forth prompt would become alternating `user` and `assistant` messages.

```python
message = client.messages.create(
    model="claude-opus-5-6",
    max_tokens=256,
    messages=[{"role": "user", "content": "What causes tides?"}],
)
print("".join(block.text for block in message.content if block.type == "text"))
```

**Mara:** The print line grew.

**Devin:** It replaces `completion.completion`. The answer arrives as blocks in `message.content`, so you join the `text` of each block whose `type` is `"text"`.

**Mara:** And the model?

**Devin:** The `claude-2.x` models are retired and return a 404 on any SDK version, so I switched to `claude-opus-5-6`. Your prompt should be validated against the new model.

**Mara:** A second script passes `stream=True` to the completions call.

**Devin:** That one becomes `client.messages.stream(...)`, and you take the text from its `text_stream`.